Drone inspections of solar farms are summarized by an agent on Claude Managed Agents. Its developer wants Claude to check the agent's stored notes against recent inspection chats and is unsure what to hand over.

A dream (Dreams is in research preview on the Claude API) always takes two kinds of input, each with its own job. The first is a pre-existing memory store, which Claude verifies, deduplicates and reorganizes. The second is a list of 1 to 100 past sessions, whose transcripts Claude mines for patterns and insights to fold into the output. In Python the `inputs` list looks like this:

```python
inputs=[
    {"type": "memory_store", "memory_store_id": store_id},
    {"type": "sessions", "session_ids": [session_a, session_b]},
]
```

The `memory_store` entry names the store through `memory_store_id`, and the `sessions` entry lists the inspection sessions in `session_ids`.